**A copied file that erases chats, and other things to leave behind**

Claude Desktop on third-party (3P) deletes a user's chats and other data at next launch if it finds a `reset-app-data` file, so that file stays out of an application-data directory copy. Leftovers from earlier versions, named `host-creds-*.json`, stay out too. Plugin server sign-ins, which the user repeats on the new device, live in `plugin-mcp-auth/` and `connectors/*/plugin-mcp/` on Windows and Linux and are skipped. The app regenerates four others: `ccd-session-secrets/`, `spaces-present/*/*/link-key`, `ccd-environment-config.json`, and `cowork-enabled-cli-ops.json`. Anything copied by mistake is deleted on the new device after quitting the app.